**Parser crashes looping over `artifacts` on some messages**

*Compliance API, `chat_messages`. My code iterates the three attachment arrays and blows up intermittently. Aren't they always lists?*

No. Any of the three can be `null`. In the response from Get chat messages (Claude Enterprise organizations only), each `chat_messages` entry lists its files and artifacts in `files`, `generated_files` and `artifacts`, and your parser needs a null check on each before iterating.

The rest of an entry consists of an `id` such as `claude_chat_msg_...`, a `role` of `user` or `assistant`, a `created_at` timestamp and a `content` array of blocks. A user message with nothing attached can look like this:

```json
{
  "id": "claude_chat_msg_01VnBPkLmtj7YdW5QrXKEA8c",
  "role": "user",
  "created_at": "2026-04-10T08:09:10Z",
  "content": [{"type": "text", "text": "Can you help me draft requirements?"}],
  "files": null,
  "generated_files": null,
  "artifacts": null
}
```